**Did the kill work? Check the status, not the name**

An engineer at a vending-machine restocking company has killed the processes in a `Terminating` sandbox pod of self-hosted Claude Managed Agents on Kubernetes. He lists the sandbox pods again and sees the same pod name.

```bash
kubectl -n cma get pods -l anthropic.com/role=sandbox -o wide
```

A new pod can have the same name, so the check is whether the pod still shows `Terminating`. Either way, he next force-stops the session's work item, its entry in the environment's queue.

If `Terminating` remains, the code can still run, with no time limit when the node isn't `Ready`. Powering off the node's machine stops it but also ends the node's other pods. Their commands can run again, and all the node's sessions wait until it's repaired or deleted. If he can't wait, he powers off the machine first and deletes the node only after that.